**Q: Is there only one CLAUDE.md, or can Claude Code use several?**

More than one. CLAUDE.md files are Claude Code's memory files, written in Markdown, and they form a hierarchy based on who each one is for:

- **Project-level CLAUDE.md** is in the root directory of the project and is shared with the team.
- **User-level CLAUDE.md** is in your configuration folder, serves one person only, and applies to all of that person's projects.

To decide where an instruction belongs, ask who needs it. The command for running the project's tests is something the whole team uses, so it goes in the project-level file. A preference that's yours alone goes in the user-level file.